A theater's stage-lighting planner on Claude Opus 4.7 sometimes answers tricky cue-ordering questions straight away, with little or no reasoning. The developer has been piling "think very carefully" lines into the prompt and wants a more orderly method.

With adaptive thinking, Claude determines whether and how much to think. On the Claude API, the route to more frequent or deeper thinking has two steps in order: raise `output_config.effort`, then steer thinking from the prompt. Claude Opus 4.7 also has thinking off when the `thinking` field is missing, so the request must ask for it:

```json
{
  "model": "claude-opus-4-7",
  "thinking": {"type": "adaptive"},
  "output_config": {"effort": "high"}
}
```

A fixed token budget is not an option, because Claude Opus 4.7 returns a 400 error for `"enabled"`. Response times grow when Claude thinks.